**Q: I like drafting emails in the visual editor on Resend's dashboard. Is there any way for an AI agent to join in there?**

The Resend connector in the Claude marketplace can connect to the visual editor in the Resend dashboard, and it can disconnect from it again. Two tools handle this:

```
connect-to-editor
disconnect-from-editor
```

The connector can also read a draft's content while collaborating on broadcasts and templates, where broadcasts are Resend's email campaigns and templates are its email templates. An agent that has the connector can therefore read what a draft broadcast or draft template says as you work on it together.